Four read-only values describe each custom tool of a Managed Agents agent on Amazon Bedrock in Terraform: its name, its description, the schema of its input parameters and its permission policy. The public-beta Anthropic Terraform provider returns them through the `anthropic_beta_bedrock_agent` data source as `name`, `description` and `input_schema`, each of type String, along with the nested `permission_policy`. The nested schema that gathers these four attributes is called `tools.custom`.

```text
tools.custom.name
tools.custom.description
tools.custom.input_schema
tools.custom.permission_policy
```